# Refactoring recipe: one reader function for both stream types

An application on Claude Managed Agents (beta, header `managed-agents-2026-04-01`) may read the session-level stream and several session thread streams. Each thread of a multiagent session has a stream of its own, which takes `event_deltas[]` with the same two values (`agent.message`, `agent.thinking`) and delivers `event_start` and `event_delta` in the same shape. The logic that accumulates preview fragments and reconciles them with the buffered `agent.message` therefore carries over without edits, and a single Python function can serve both.

```python
def read(stream, idle_type):
    previews = {}  # fresh for this connection
    for event in stream:
        if event.type == "event_start":
            snapshot = accumulate_managed_agents_event(None, event)
            if snapshot is not None:
                previews[event.event.id] = snapshot
        elif event.type == "event_delta":
            preview = accumulate_managed_agents_event(
                previews.get(event.event_id), event
            )
            if preview is not None:
                previews[event.event_id] = preview
        elif event.type == "agent.message":
            final = accumulate_managed_agents_event(
                previews.pop(event.id, None), event
            )
            print("".join(block.text for block in final.content))
        elif event.type == "span.model_request_end":
            previews.clear()
        elif event.type == idle_type:
            break
```

The dictionary is local because every stream connection needs a separate accumulator instance.

Two things vary between callers. One is the opening call, and the other is the event that ends the loop:

```python
with client.beta.sessions.events.stream(
    session.id, event_deltas=["agent.message"]
) as stream:
    read(stream, "session.status_idle")

with client.beta.sessions.threads.events.stream(
    child_thread.id, session_id=session.id, event_deltas=["agent.message"]
) as stream:
    read(stream, "session.thread_status_idle")
```

The thread method puts the thread ID first and names the session through the `session_id` keyword. Its exit event, `session.thread_status_idle`, signals that the thread's turn is complete and the thread is idle. Deltas are not replayed, so either connection has to be open before the model request that it should preview begins.